**Q: My Claude Code sign-in goes through the browser, and it's failing with talk of a "listener" or a "callback server". What kind of error am I looking at?**

It's an authentication error. Claude Code puts these three messages in that category:

- `The browser can't return the sign-in to Claude Code automatically`
- `Couldn't start the local listener that receives the browser sign-in. Try again.`
- `Failed to start OAuth callback server`

The local listener is the part that receives the sign-in from your browser, and the message about it tells you to try again. For any of the three, look under authentication troubleshooting.